Among the items on the review checklist in `journal-entry-prep`, a skill of Anthropic's Finance & Accounting plugin, are four checks the reviewer makes before approving a journal entry. Auto-reversal must be set appropriately, and accruals should reverse. The amount must fall within the preparer's authority level. The entry must not duplicate one that already exists, and any unusual or large amount must be explained and justified.